**If I ask Claude where my net worth is heading using my PocketSmith data, the prediction draws on PocketSmith's own forecasting, correct?**

Correct. The PocketSmith Complete Access connector, which gives Claude full access to your data in the PocketSmith personal finance software, uses PocketSmith's forecasting engine to predict future cashflow and net worth. For planning ahead, it also lets you manage budget events, which PocketSmith describes as the events "that map out your future." The connector's tool list in the Claude marketplace includes `cash_flow_forecast` and `forecast_accuracy`, along with `create_event` and `delete_event`.